**Migration diary: a C# service changes Google Cloud offerings for Claude**

*Monday.* The service is moving from Claude Models on Google Cloud (Anthropic managed) to Claude Models on Google Cloud (Google managed). Access comes first, so I checked that our project and the identity making the calls meet the requirements for the Google managed offering.

*Tuesday.* I installed the package before touching code:

```bash
dotnet add package Anthropic.Vertex
```

Then `AnthropicGoogleCloudClient` gave way to `AnthropicVertexClient`. Teams on other SDKs asked for their equivalents. Go goes from `googlecloud.NewClient()` to `vertex.WithGoogleAuth()`, Java from `GoogleCloudBackend` to `VertexBackend`, PHP from `Anthropic\GoogleCloud\Client` to `Anthropic\Vertex\Client`, Ruby from `Anthropic::GoogleCloudClient` to `Anthropic::VertexClient`, and Rust from `google_cloud::Client` to `vertex::Client`.

*Wednesday.* Our Messages API calls through the client needed no edits except the model ID. We use Claude Haiku 4.5, which is earlier than Claude 4.6, so `claude-haiku-4-5-20251001` became `claude-haiku-4-5@20251001`, with `@` replacing the hyphen before the snapshot date. The cURL health check was more work, because it needed a new URL, new headers, and a new body.

*Thursday.* I compared our features with the unsupported list. For tools and agents, the Google managed offering lacks code execution, web fetch, and advisor among server-side tools; Agent Skills, MCP connector, and programmatic tool calling in agent infrastructure; and Claude Managed Agents. We use none of them.

*Friday.* A test request confirmed the setup, and then I ran our own code. The last item before production traffic moves is reading the rate limits, which Google Cloud manages.